**Since unreadable thinking gets dropped on a model switch anyway, that's a safe moment to tidy up the prompt and history, yes?**

No. Leave the system prompt, tools, and earlier messages as they are when you change Claude models. On a model with preserved thinking, such as Claude Opus 5.6, thinking blocks are tied to `system`, `tools`, and every message before them. Editing any of these fails the prefix check, and the request can get a 400 error. There is one exception to the rule of keeping things identical: a switch to a model that doesn't accept system messages. Plan for that case, because any switch can land on such a model, including switches made for you by a router or a fallback.